**Annotated findings from a monthly access review**

A storage administrator reviewed AWS logs for a Claude Platform workspace on Enterprise Frontier Safeguards (EFS, beta). The workspace uses an Amazon S3 bucket outside `us-east-2` and a customer-managed key. Her findings follow, each with a verdict.

**Finding: the key's audit log has far fewer Anthropic entries than the workspace had requests.** Expected. Once the key is in effect, Anthropic's calls appear in the log, but requests and log entries don't pair one to one.

**Finding: those entries show `userIdentity.accountId` `915198916910` and a `userIdentity.principalId` ending in `:anthropic-cmek`.** Expected. That is how CloudTrail displays the identity named on the setup page for the key's service, the only caller that should appear besides her own team.

**Finding: `AssumeRole` calls into the IAM roles created by the bucket setup come from `804820989669`, a different account.** Expected. Her setup file came from the Claude Console and names that account. She found the calls under **Event history** in `us-east-2`, the region to open wherever the bucket is located.

**Finding: she has no list of which objects were read, written or deleted.** A gap in her logging. The `AssumeRole` check shows who took on the roles, and logging object operations is a further step that she hasn't taken.

**Finding: one call to the key came from an account that belongs neither to her team nor to `915198916910`.** Escalate. Any other caller of the bucket or the key is a reason to contact the Anthropic account team, which she did that day.